**Claude Design has its own separate usage allowance, doesn't it? I assumed my design work wouldn't touch the limits for everything else.**

That assumption doesn't hold after June 17, 2026. Anthropic's changelog entry from that date states: "Claude Design now shares usage limits with the rest of your work in Claude." Design work and your other work in Claude therefore fall under the same usage limits. The change came in the update that also made Claude Design follow a user's design system across projects, added editing directly on the canvas, and supported handoff to Claude Code. At that point the product was in beta on paid plans.